**Is there a cap on daily risk detection costs?**

*Worst case question: session volume spikes on our self-hosted Claude Managed Agents server. I assume risk detection just keeps reviewing and the charges are unbounded?*

They are bounded. Risk detection checks, which review agent sessions, stop at a daily spend limit of $2,000 USD. The limit is measured at list prices, so that is the basis to use when you work out how close a busy day comes to it.

The spend in question comes from the reviews themselves: each one calls Claude Haiku 5.5 through your server's inference provider, and the provider bills you. If you want costs to stay well under $2,000 a day, an administrator can select fewer agents to review and watch the last completed check's cost on the **Risk detection** page.